**Test users only**

**Test users only** is one of the values that the **Who can link** setting can show on the **Settings** tab of an OAuth app in the Claude Console. When a developer preparing the app for sign-up with Claude from a connector, a beta feature, finds this value, the action for setting who can sign in is to add their test users to the app.